**I've got embeddings back from Voyage AI and now I need to compare them. Is there one "correct" way to measure how far apart two of them are?**

No single measure is required. An embedding is a list of floating-point numbers representing a piece of text, and the distance between two such vectors indicates how related the texts are, with smaller distances predicting higher relatedness. The embeddings guide in Anthropic's Claude Cookbooks repository (`third_party/VoyageAI/how_to_create_embeddings.md`) answers this in its FAQ: "Cosine similarity is a popular choice, but most distance functions will do fine." Cosine similarity is therefore the common pick, and it is the measure that the guide's own code snippet calculates, but the guide does not treat it as the only valid option for comparing two embedding vectors.